**I'm porting our "get agent" script to Google Cloud (Anthropic managed). How do I authenticate, and where does the workspace ID go? On AWS we passed it as a header.**

It moves into the URL path. For Claude Managed Agents on Google Cloud (Anthropic managed), the documented call to the beta Get Agent endpoint is:

```bash
curl https://claude.googleapis.com/v1/projects/$ANTHROPIC_GOOGLE_CLOUD_PROJECT/locations/global/workspaces/$ANTHROPIC_GOOGLE_CLOUD_WORKSPACE_ID/invoke/v1/agents/$AGENT_ID \
    -H 'anthropic-version: 2026-10-21' \
    -H 'anthropic-beta: managed-agents-2026-04-01' \
    -H "Authorization: Bearer $(gcloud auth application-default print-access-token)"
```

The path names your project, the `global` location and your workspace, followed by `/invoke/v1/agents/$AGENT_ID`. This call sends no `anthropic-workspace-id` header. Authentication is a bearer token in the `Authorization` header, printed by `gcloud auth application-default print-access-token`.